An online shop's developer notices that her code review agent assigns one helper to each fifty-line slice of a checkout file. No helper sees a whole concern, and the token bill is large.

The fix is granularity guidance, as found in the `Workflow` tool description of Anthropic's orchestration mode example for the Claude API. `Workflow` is a custom tool that runs subtasks as parallel agents. The Python text reads:

```python
"Granularity: scope each subtask to a distinct concern, component, or question rather "
"than per line or per file section. Scale the count to what the user asked for: a "
"focused review of a module of a few hundred lines rarely needs more than about ten "
"subtasks; a broad audit of a large codebase can justify more.\n\n"
```

Applied to checkout, subtasks become concerns such as discount logic, tax rounding and error handling. About ten or fewer usually covers a module of a few hundred lines, while auditing the shop's entire large codebase could warrant a higher count.